The Public Holdings connector for Claude supports three activities on a Public investment portfolio: checking holdings, researching assets and preflighting trades. These activities extend across four asset classes, which are equities, options, bonds and crypto. According to its listing in the Claude marketplace, all of this is done from inside Claude.